A dashboard at a recruiting firm shows interview calls on Zoom, and Tomás, the developer who maintains it, gets a complaint: a call that had finished flipped back to an earlier status. An older notification had been processed after a newer one and overwrote it. His first idea is to refuse anything that doesn't come in sequence.

The Zoom plugin's guide "Meeting + Webhooks + OAuth Refresh Orchestration" (partner-built, in anthropics/knowledge-work-plugins) takes a different line. Its rule for the webhook event processor has three parts: accept out-of-order events, keep a `last_event_ts` value, and reject stale writes when necessary. A stale write is an update older than what the meeting record already reflects. So Tomás keeps receiving events in whatever order they come, stores `last_event_ts` alongside the meeting state, and lets the `ProjectionWorker`, which applies events to that state, turn away an outdated update when it needs to.